**How can I see which parts of my plugin Claude Code actually picked up, and why the rest failed?**

Run `/plugin` inside the Claude Code session and look at two tabs.

The **Installed** tab lists your plugin. Open the plugin's details and you'll see the components that Claude Code found. Components are the pieces a plugin can hold, such as skills, agents, hooks, and MCP servers.

The **Errors** tab covers the other half of your question: it lists whatever failed to load and gives the reason. A typical entry is a path in your manifest, the `plugin.json` file, that doesn't exist. If you've just edited files on disk, run `/reload-plugins` before opening `/plugin`, so that your edits are applied.